# Troubleshooting: MCP enum handling built from SEP-1330

These entries cover code that handles enums (fields with a fixed list of values) in Model Context Protocol (MCP) elicitation, following SEP-1330, "Elicitation Enum Schema Improvements and Standards Compliance".

**Symptom: a client shows no options for some single-select fields.**
Check whether it looks only for an `enum` array. In SEP-1330 a single-select enum comes in two varieties, joined in one TypeScript union:

```typescript
export type SingleSelectEnumSchema =
  UntitledSingleSelectEnumSchema | TitledSingleSelectEnumSchema;
```

The two members share `type: "string"` and the optional `title` and `description` fields, so those fields cannot tell them apart. The untitled member lists its values in `enum`, and the titled member lists them in `oneOf`. A client has to read both.

**Symptom: server code expects one value and receives several.**
Look at whether the field is a multi-select enum. SEP-1330 proposed adding array as an `additionalProperty` type in `ElicitResponse`, so that more than one selected enum value can come back to the server. Code that reads the response needs to accept an array for such a field.

**Symptom: the proposal and the current specification disagree.**
Follow the specification. SEP-1330 is a Standards Track proposal by chughtapan, created on 2025-08-11, and it has reached Final status. Its text is preserved as a historical record of what was accepted and does not track changes made to the protocol afterward. The current MCP specification and its changelog state the authoritative requirements.